Two questions shape the IAM role that an admin creates for federated access to Claude in Amazon Bedrock: which identity provider is trusted, and which models may be called. The trust policy settles the first by naming a SAML, OIDC or AWS Identity Center provider. The permissions policy settles the second by listing the allowed model ARNs and granting, on those alone, `bedrock-mantle:CreateInference`.